# Troubleshooting: The Cache Was Warmed, but the Claude API Response Still Starts Slowly

**Applies to:** speculative prompt caching, the Claude Cookbook pattern of warming the prompt cache while a user types, with the Anthropic Python SDK.

**Check first whether the cache was hit.** Read `cache_read_input_tokens` from the `usage` of the real request's response:

```python
print(getattr(response.usage, "cache_read_input_tokens", "---"))
print(getattr(response.usage, "cache_creation_input_tokens", "---"))
```

The Cookbook demo (published May 15, 2025, code configured for `claude-sonnet-5-5`) shows both signatures. Its warm request reported 151,629 cache read input tokens and 0 cache creation input tokens. Its standard, unwarmed request reported the reverse: 0 read and 151,629 created. Numbers that resemble the second pattern mean the real request built the cache itself.

**Likely cause: the contexts differ.** Warming only helps when the warming request and the actual request use exactly the same context. Avoid rebuilding or editing the cached block. Copy the message that was warmed, then place the question in its own block after it:

```python
cached_message = copy.deepcopy(initial_message)
cached_message["content"].append(
    {"type": "text", "text": f"Answer the user's question: {user_question}"}
)
```

**The opposite symptom: a hit you did not want.** If a new session or test run reads a cache entry left by an earlier one, add a timestamp to the cached text to stop that sharing. The recipe begins its context with:

```python
f'Current time: {datetime.datetime.now().strftime("%Y-%m-%d %H:%M:%S")}'
```

The timestamp is part of the cached context, so the recipe produces it once when building `initial_message` and both requests reuse that value through the copy.